The FreshBooks connector for Claude lists 20 tools, divided by name prefix into three groups: `accounting-reports`, `accounting` and `business-profile`. Five tools carry the `accounting-reports` prefix and 14 carry the `accounting` prefix. The `business-profile` group holds a single tool, `business-profile__list_businesses`. In every name, a double underscore separates the group prefix from the rest.